By the time application code catches an error from a Claude API SDK, the request may already have been sent more than once. The reason is that the SDK performs its own retries, where any apply, and passes the error on only when they have not succeeded. A handler such as Python's `except anthropic.APIStatusError` branch sees the failure that remains after those SDK retries.